**Q: Can I edit a Claude Enterprise plugin version in place? Also, why does the plugin object carry two version IDs?**

Versions cannot be edited. Each upload creates a new, immutable version, whether it comes from the Plugins API, from claude.ai or from a Git synchronization. A fix therefore always arrives as another version.

The plugin keeps two pointers into that history. `latest_version_id` is the newest version, and `served_version_id` is the version members are served. They can differ, as in this excerpt from a plugin object:

```json
{
  "served_version_id": "pluginver_01Km7tL4pR9xF5sU2zV3jP6q",
  "served_version_pinned": true,
  "latest_version_id": "pluginver_01Jd5sK2nQ8wE4rT6yU1iO3p"
}
```

Here the plugin is pinned to an earlier version, so the newer one is stored but not served.